Totals on the **Breakdown** tab (beta) of **Analytics** in the Claude government organization admin portal agree with the Analytics API when both cover the same days. The Analytics API is the way to read usage and estimated cost from a script. Neither **Breakdown** nor the API is guaranteed to equal the **Overview** tab, whose totals can differ from both.